An HR director notices that his contract reviews carry a different banner from those of a staff attorney at another company, although both use the commercial-legal plugin from the repository anthropics/claude-for-legal. The difference comes from the role each chose in the plugin's cold-start interview, the setup conversation that asks who will use it day to day. That answer sets the work-product header on every /review, /amendment-history and /renewal-tracker output. A lawyer gets:

```
PRIVILEGED & CONFIDENTIAL — ATTORNEY WORK PRODUCT
```

A non-lawyer gets:

```
RESEARCH NOTES — NOT LEGAL ADVICE
```

Non-lawyer outputs are also framed as research. The HR director picked a non-lawyer option, so he sees the second header, while the attorney sees the first.